A status page from the Project Artifact plugin includes an overview that lists success criteria, a view of the workstream sequence, and a persistent "next steps" strip. Other tabs are optional. They cover background, plan, risks and open questions, and decisions/FAQ, and the plugin adds each one only when there is substantive content to put in it.